Resources in the Model Context Protocol (MCP) are passive, read-only data sources that provide context, and in a multi-server workflow the user can select them from different servers by URI. For a vacation plan, the user might include `calendar://events/2027-06` from a Calendar/Email Server and `travel://preferences/europe` from a Travel Server. The AI application first reads every selected resource to gather context for the model. Using that context, the model then follows the prompt the user invoked.